Sesh Nalla, VP of engineering at Datadog, described how agents changed the engineer's job in a July 21, 2026 claude.com article. "You're no longer writing the code; you're shaping the work," he said. Shaping the work, in his account, means deciding what the agent should see, what tools it should have, what success means and how failure should be detected. He likened the shift to everyone being "promoted three levels up into the management chain," a move he said engineers didn't sign up for.